**Unrequested reasoning summaries from Claude Opus 4.6**

After thinking is turned on for Claude Opus 4.6, summary text appears in the thinking blocks although the Claude API request never asked for it. Claude Sonnet 4.6, Claude Opus 4.5 and Claude Haiku 4.5 do the same. An application with no use for that text sets `display` to `"omitted"` inside `thinking`, which leaves the blocks empty without changing billing. The summaries appear because these four models default `thinking.display` to `"summarized"`.